# A session's memory is settled before it starts

Claude Managed Agents begins every session with a fresh context, and whatever the agent worked out is lost when the session ends. Memory stores, a beta feature, are how information persists. A memory store is a workspace-scoped collection of text documents that outlasts the sessions using it.

The set of stores a session can reach is decided once. Stores are listed in the session's `resources` array in the request that creates the session. In this respect they differ from file resources: a running session cannot gain a memory store or drop one. An application therefore has to know which memory a task needs before the session is created.

That list can hold up to 8 stores. Splitting memory across several makes sense when its parts have different owners or different access rules. Three patterns are common:

- **Shared reference.** Standards, conventions or domain knowledge sit in one read-only store that many sessions attach, apart from the read-write store each session uses for itself.
- **Product structure.** Each end user, team or project gets a store, while all of them run on one agent configuration.
- **Lifecycle.** A store may need to outlive any single session, or to be archived on a schedule of its own.

With several directories mounted, the agent needs to tell them apart, and the platform supplies that information. For every attached store, a brief description is added to the system prompt automatically. It contains the display name, the mount path, the access mode, the store's `description`, and any `instructions` given for this session. Developers do not need to write these details into the prompt themselves. On Amazon Bedrock the mechanism differs: the agent uses memory tools run by the service instead of a mounted directory.